**`/standup` skill**

`/standup` is one of the skills included in the Engineering plugin for Claude Cowork. Its job is to generate a standup update from recent activity. It sits in the same plugin as `/incident-response`, and standups are one of the engineering workflows the plugin covers, along with code review, architecture decisions, incident response, and technical documentation.